**What counts against the usage limit on claude.ai**

A graduate student has been rationing her messages on claude.ai, counting each one on a sticky note. The tally never predicts how quickly her usage limit runs down, and days with large uploaded files seem to drain it fastest.

She is counting the wrong unit. In both Chat and Cowork on claude.ai, the usage limit is measured in tokens, the small units of text that Claude processes. Every activity draws on that limit: reading her prompt, processing her files, thinking and writing the response.

So the thinking and file processing count along with the visible reply. One way to spend less is the effort setting, which controls how thoroughly Claude works before answering. At lower effort Claude uses fewer tokens, and each task takes a smaller share of her limit.